**In our OpenTelemetry data from Claude Code, how do I tell whether a tool call was decided by auto mode or by one of our permission rules?**

Look at the `tool_decision` events. Claude Code 2.1.301 (October 15, 2026) added `classifier_verdict` and `permission_mode` to them, so that decisions by the auto mode classifier, which checks tool calls in auto mode, can be told apart from permission rules.

The same release added a third field, `classifier_category`, which names the built-in rule that a classifier block matched. That one is conditional and is included when this is set:

```
OTEL_LOG_TOOL_DETAILS=1
```